**I never edited a message, only pruned one thinking block. Why the 400?**

*To save space, my code omits a thinking block from the middle of the history before calling Claude Haiku 5.5 on the Claude API. Same user, same session, and I get "bound to a different conversation."*

The pruning is the cause. Preserved thinking applies a prefix check, which looks at the content that comes before each thinking block. A block fails in two situations: something earlier changed after Claude produced the block, or a thinking block between others was left out or moved. Yours is the second.

Keeping the same user and session doesn't help, because the check compares neither. In this error, "a different conversation" means different content ahead of the block. Stop omitting or reordering those blocks, and keep the history append-only.